**Q: Checking something: the engineering-workflow example's `.mcp.json` mixes server types, with Linear on `sse` and the rest on `http`?**

Yes, that matches the file. The `.mcp.json` of the `engineering-workflow` template plugin, in the create-cowork-plugin skill of Anthropic's knowledge-work-plugins repository, declares three MCP servers under the `mcpServers` key, and each has a `type` and a `url`. The `linear` server uses type `sse` at https://mcp.linear.app/sse. The `github` server uses type `http` at https://api.githubcopilot.com/mcp/, and `slack` also uses `http`, at https://slack.mcp.claude.com/mcp.

```json
{
  "mcpServers": {
    "linear": {
      "type": "sse",
      "url": "https://mcp.linear.app/sse"
    },
    "github": {
      "type": "http",
      "url": "https://api.githubcopilot.com/mcp/"
    },
    "slack": {
      "type": "http",
      "url": "https://slack.mcp.claude.com/mcp"
    }
  }
}
```